**The `citations` list on a response text block**

In a Claude API response with citations enabled, `citations` is a list attached to a text block that is backed by a supplied document. The answer arrives in `response.content` as several text blocks, and one block's list can hold more than one citation. This shortened view follows the Claude Cookbook's plain text example:

```json
{
  "type": "text",
  "text": "You'll receive an email with your tracking number once your order ships. If you don't receive a tracking number within 48 hours of your order confirmation, please contact our customer support team for assistance.",
  "citations": [
    {
      "type": "char_location",
      "cited_text": "Once your order ships, you'll receive an email with a tracking number. ",
      "document_title": "Order Tracking Information"
    },
    {
      "type": "char_location",
      "cited_text": "If you haven't received a tracking number within 48 hours of your order confirmation, please contact our customer support team.",
      "document_title": "Order Tracking Information"
    }
  ]
}
```